**`fallback_credit_token` (beta Messages API body parameter)**

`fallback_credit_token` carries the token that a refused Claude Messages API request returned in its `stop_details`. Passing it on the retry gets the retry's cache-creation tokens, for the prefix that was warm on the refused model, billed at the cache-read rate. Redemption has conditions: the same organization and workspace, the same request body (optionally extended by one appended `assistant` message), an eligible fallback model, the same platform, and no more than 5 minutes since the refusal. A mismatch is a 400.

```json
{"fallback_credit_token": "<token from stop_details>"}
```